# Two models, two rates: token accounting under the advisor tool

One Messages API response can contain work from two models when the advisor tool (beta, header `advisor-tool-2026-03-01`) is active. The executor is the faster, cheaper model named in the request. The advisor is the higher-intelligence model named in the tool definition, and each consultation runs as its own sub-inference.

Because the two models have different prices, the `usage.iterations[]` array itemizes their work. An entry of `type: "message"` is an executor pass, priced at executor rates. An entry of `type: "advisor_message"` is a consultation, priced at the rates of the advisor shown in its `model` field, such as `claude-opus-5-6`.

The top-level `usage` fields, including `input_tokens`, `output_tokens` and `cache_read_input_tokens`, add up the executor passes and leave the advisor out. Suppose, with illustrative numbers, that the executor's first pass reports 600 input tokens, the advisor's entry reports 900, and the executor's second pass reports 2,100. Top-level `input_tokens` is then 2,700, and the advisor's 900 appear only in its own entry. The figure 2,700 does not describe the size of any prompt that was sent, because every executor pass re-sends the growing conversation, earlier output included. Cost-tracking logic should therefore read `usage.iterations`.

The economics rest on how little the advisor writes. A consultation typically yields 400 to 700 tokens of text, or 1,400 to 1,800 tokens once thinking is counted. The full final output, whether a code module or a research report, comes from the executor at its lower rate, and that division of labor is where the savings originate.